**Worked example: the commerce-agents merchant agent on Microsoft Foundry**

A team wants to run the merchant agent from Anthropic's `commerce-agents` repository on the Claude Agent SDK, with Microsoft Foundry as the platform. The merchant package, `merchant_agent_sdk`, substitutes one for one for `shopping_agent_sdk`, so its `make_options()` also returns `(options, toolset)`.

```python
from claude_agent_sdk import ClaudeSDKClient
from merchant_agent_sdk import make_options

options, toolset = make_options()
options.env.update({
    "CLAUDE_CODE_USE_FOUNDRY": "1",
    "ANTHROPIC_FOUNDRY_RESOURCE": "your-resource",
    "ANTHROPIC_FOUNDRY_API_KEY": "your-azure-key",
})
options.model = "your-deployment-name"
async with ClaudeSDKClient(options=options) as client:
    ...
```

The update comes before the client opens. It lists only Foundry variables, since the SDK overlays `env` on the inherited environment.

Foundry requires `CLAUDE_CODE_USE_FOUNDRY=1` together with either `ANTHROPIC_FOUNDRY_RESOURCE` or `ANTHROPIC_FOUNDRY_BASE_URL`; the team chose the resource. It authenticates with `ANTHROPIC_FOUNDRY_API_KEY`, and the alternative is Entra ID through the Azure default chain. The model id is a deployment name.

The SDK starts the Claude Code CLI, which makes the model calls. To pin the deployment names that the CLI uses for its Sonnet and Opus calls, the team can add the optional `ANTHROPIC_DEFAULT_SONNET_MODEL` and `ANTHROPIC_DEFAULT_OPUS_MODEL`. If the platform needs its own id for the CLI's small-model calls, `ANTHROPIC_DEFAULT_HAIKU_MODEL` supplies it. These variables belong to Claude Code and are documented there.

The repository's `tests/test_platform_seams.py` checks that the Foundry environment reaches `ClaudeAgentOptions` in both SDK runtimes. No test has cloud credentials, so the team still needs to run a live Foundry conversation before depending on the setup, as the deployment guide recommends.